**We just signed up for Claude Platform on AWS. I assumed I'd manage our rate limits through AWS quotas. Is that where they live?**

No. Anthropic manages the rate limits for Claude Platform on AWS directly, and AWS quota systems are not involved. As a new organization, you are placed on the Start usage tier.

A second kind of limit matters if you plan to scale quickly. Claude Platform on AWS is subject to ramp limits, which cap how fast your organization's token usage on a given model can grow. Plan your rollout around both the Start tier's rate limits and that ceiling on growth.